**Q: Since my MCP resource has `mime_type="application/json"`, I have to turn the result into a JSON string before returning it, don't I?**

That step isn't needed. The Model Context Protocol (MCP) Python SDK automatically serializes whatever your resource function returns, so you can skip the manual conversion and return the appropriate Python data structure.

```python
@mcp.resource(
    "docs://documents",
    mime_type="application/json"
)
def list_docs() -> list[str]:
    return list(docs.keys())
```

This function returns a plain `list[str]` taken from the keys of `docs`, a mapping of document IDs to contents. The `mime_type` is a hint that tells the client what kind of data to expect, and the SDK does the serializing.